**Saving and replaying captured Zoom video**

To keep captured frames and view them later, the zoom-meeting-sdk-windows skill in the partner-built Zoom plugin appends every frame from the Zoom Meeting SDK for Windows to one binary file, using the flags `std::ios::binary | std::ios::app`. The Y (brightness) buffer goes first, the U buffer second and the V buffer last. For playback, the skill suggests `ffplay` with the pixel format and video size stated explicitly, pointed at the file the example writes, `output.yuv`.

```
ffplay -f rawvideo -pixel_format yuv420p -video_size 1280x720 output.yuv
```

```cpp
std::ofstream outputFile("output.yuv", std::ios::binary | std::ios::app);
outputFile.write(data->GetYBuffer(), ySize);    // Brightness
outputFile.write(data->GetUBuffer(), uvSize);   // Blue-difference
outputFile.write(data->GetVBuffer(), uvSize);   // Red-difference
```